A script that saves Claude Code plugin options from stdin can learn which ones were stored by reading the `saved` names, and it also gets the `unconfigured` names if they could be read back. A script that only inspects the plugin receives `schema`, `choices`, starting `inputs`, and the `configured` and `unconfigured` names. Both results arrive as a single object on stdout from `claude plugin configure --json` (v2.1.285 or later), and the presence of `--values-stdin` selects the first shape.

```bash
claude plugin configure formatter@my-marketplace --values-stdin --json < values.json
```